**Boot failure from half a credential pair**

A Claude apps gateway fails at boot when its Claude Platform on AWS upstream has an access key ID but no secret access key, or the reverse. Supplying SigV4 credentials explicitly, rather than through the AWS default credential chain, takes both values, and a session token may accompany them in `auth.aws_session_token`. On an `anthropicAws` upstream in `gateway.yaml`, the two fields are `auth.aws_access_key_id` and `auth.aws_secret_access_key`.

```yaml
upstreams:
  - provider: anthropicAws
    region: us-east-1
    workspace_id: wrkspc_...
    auth:
      aws_access_key_id: ${AWS_ACCESS_KEY_ID}
      aws_secret_access_key: ${AWS_SECRET_ACCESS_KEY}
```